**Q: Quick way to check which of my Claude Code mod's gating hooks are missing a `.catch`?**

Run `claude plugin validate`. Claude Code 2.1.290 (October 5, 2026) extended its output so that each hook a mod registers at a gating site is listed together with whether it has a `.catch`. For machine-readable output, such as in a script, add `--json` and read the `gatingHooks` entry, which holds the same information:

```
claude plugin validate --json
```

The listing covers hooks registered at gating sites, so look there for the ones reported without a `.catch`.